Members of the same group in Claude Enterprise do not draw down a common budget. Each one is measured against the group's limit using only what that person has spent. The Spend Limits API marks such a member's effective limit with `source` set to `rbac_group`, which applies if the organization uses group-based limits. For members lacking a per-user override, the other inherited origins are the seat tier, shown as `seat_tier`, and the organization-wide default, shown as `organization`.